**Letting a person use Claude in Slack when the Grid has several paired Claude organizations**

In a Slack Enterprise Grid where a Claude organization other than yours is paired too, restoring a refused person's access takes both a membership change and a change of channel. The person joins a workspace that is paired with your Claude organization, and the conversation happens in a channel belonging only to that workspace rather than in the Grid-shared channel. These steps clear the Claude Tag notice "Claude can't work with you in this conversation", which you can verify by having the person mention Claude once more.